On the Claude API, the effort setting governs a model's total token spending for a request. That spending falls into three parts: thinking, the text of the reply, and tool calls. The share that each part takes differs from one Claude model to another, so the same change in level can cut mostly thinking on one model and a different mix on the next. In an agent loop, where the application calls the model repeatedly until a task is done, effort usually changes the number of calls as well.